**Troubleshooting: prefilled JSON requests to Claude**

Prefill is the technique of ending a Messages API request with a partial assistant message. The Claude Cookbook "JSON mode" notebook (March 3, 2024) uses it to skip the introductory sentence and go directly to JSON, with this final entry in `messages`:

```python
{"role": "assistant", "content": "Here is the JSON requested:\n{"}
```

**Symptom 1: the request returns a 400 error.**

*Cause:* the model does not accept prefill. Every current model (Claude Opus 5.5, Claude Sonnet 5.5, Claude Fable 5.1 and Claude Haiku 5.5) rejects a request ending in an assistant message. The notebook sets `MODEL_NAME = "claude-haiku-4-5"` for exactly this reason: the legacy Claude Haiku 4.5 is the only model that takes prefill. Swapping in a current model while keeping the assistant message triggers the error, and moving from Haiku 4.5 to Haiku 5.5 is no exception.

*Fix:* delete the trailing assistant message. For JSON guaranteed to follow a schema, switch to structured outputs by setting `output_config.format` with that JSON schema.

**Symptom 2: the call succeeds on Claude Haiku 4.5, but the reply will not parse.**

*Cause:* the "{" belongs to your prefill, and the returned text leaves it out. In the notebook's run the reply began at `"athletes":[`, one brace short of a complete object.

*Fix:* prepend the brace and cut at the last closing brace. Here `message` is the reply text, in Python:

```python
import json

output_json = json.loads("{" + message[: message.rfind("}") + 1])
```